More than half of an $8.9 billion net worth was pledged to social causes in 2021 by Kakao founder Brian Beom-su Kim. To back the people and organizations applying technology to social problems, with particular attention to AI, Kim launched a nonprofit. Anthropic's customer case study profiles that nonprofit, which is called Brian Impact Foundation.